**Why Claude Code refuses bypass permissions or a new cloud session**

If Claude Code declines to create a cloud session and prints `Cloud sessions cannot be created from a --restricted session`, the cause is how the current session was launched: with the `--restricted` flag. Similarly, a request for the `bypassPermissions` permission mode that fails with `Error: bypassPermissions not supported in restricted mode` traces back to the same mode. Both limits belong to Claude Code's restricted mode, which allows neither `bypassPermissions` nor creating cloud sessions.